A clean checkout and nothing but placeholder config are the conditions under which an entry in Anthropic's Claude Code playground has to run. The same checkbox asks for a header on the code: the copyright and SPDX header must appear in every code file, not only in some of them. These two requirements make up the fifth item of the pre-flight checklist found in the pull request template of anthropics/claude-code-playground, which the Anthropic DevRel team maintains.